**Computer use: a screenshot after each action**

Computer use, in which Claude operates an interface through the computer tool, pairs every action with visual feedback. Each time Claude does something such as typing text or clicking a button, it immediately receives a screenshot. Claude uses that image to understand what happened as a result of the action. The screenshot is an essential part of how computer use works and should not be regarded as a nice-to-have extra.